**Real paths for a symlinked home directory in Claude Code sandbox settings**

A real path is the location that a symlinked home directory resolves to, such as `/data/you`. Adding real paths lets Claude Code's sandboxed commands write to allowed `~/` paths when the home directory sits behind a symlink. Find yours in your shell:

```bash
cd ~ && /bin/pwd -P
```

Leave the existing `~/` allow and deny entries in place and put the real paths beside them. Update the deny entries first and the allowed paths second. Where an administrator manages the sandbox settings, ask the administrator to make these changes.